Lemon8 is on the exclusion list for Consumer Social / Media in the S&P Global funding-digest skill's sector seed reference, `sector-seeds.md`. The file warns that this brand name resolves in S&P Global to Lemon8 B.V., a small Dutch company, and not to the ByteDance social media app. It also notes that ByteDance's apps are subsidiaries with no independent funding rounds. The name must therefore not be used as a seed, or starter company, for a sector search.